# Troubleshooting `assume_role` on a Claude apps gateway Bedrock upstream

`assume_role` makes the Claude apps gateway call `sts:AssumeRole` on a role you name, possibly in another AWS account, and sign that upstream's Bedrock requests with the one-hour credentials from STS. The gateway's own identity is used only for the STS call.

**The gateway won't start.** Check the version first: a gateway earlier than Claude Code v2.1.281 refuses to start when it finds the key. Then look for `aws_bearer_token` beside it. `assume_role` needs SigV4 source credentials, and that combination also blocks startup.

**The log shows an STS refusal.** The gateway logs the error along with what to check. Confirm that the role's trust policy allows `sts:AssumeRole` for the gateway's own principal, such as its IRSA or ECS task role, and that this principal has `sts:AssumeRole` on the role. It needs no Bedrock permission. If the trust policy has a `Condition` of `StringEquals` on `sts:ExternalId`, the upstream must set `external_id`. With no `external_id`, remove the `Condition`.

**STS is unreachable.** The gateway calls the regional endpoint `sts.<region>.amazonaws.com`, so its network must reach that host.

**STS calls should use the FIPS endpoint.** Put `AWS_USE_FIPS_ENDPOINT=true` in the gateway's environment instead of `use_fips_endpoint` in an AWS config file.

**A different upstream served the request.** After an STS refusal or outage, the gateway doesn't send the request with the failing upstream's own credentials. It moves to the next upstream listed in `gateway.yaml`. If that one lacks `assume_role`, it serves the request with its own credentials, so keep it in the list only if you want that fallback.